**The `"userSettings"` source of `updateSettings()`**

`"userSettings"` is the source that lets the TypeScript Agent SDK's `updateSettings()` method, on the `Query` object, store an effort level. It accepts only `effortLevel` and saves it as the default effort level for the model the session is currently using, under `modelSettings` in the user settings file. Passing `max` writes nothing, since `max` is session-only. The running session's effort level doesn't change. This source needs TypeScript SDK v0.3.277 or later, the release that bundles Claude Code v2.1.277.